# Troubleshooting a first Go program for the Claude API

When a new Go program built on the Anthropic SDK does not print Claude's answer, compare it with this known-good `main.go` and work through the four checks below.

```go
package main

import (
	"context"
	"fmt"
	"log"

	"github.com/anthropics/anthropic-sdk-go/v2"
)

func main() {
	client := anthropic.NewClient()

	message, err := client.Messages.New(context.Background(), anthropic.MessageNewParams{
		Model:     anthropic.ModelClaudeOpus5_6,
		MaxTokens: 1000,
		Messages: []anthropic.MessageParam{
			anthropic.NewUserMessage(anthropic.NewTextBlock("How do tides work?")),
		},
	})
	if err != nil {
		log.Fatal(err)
	}

	for _, block := range message.Content {
		if textBlock, ok := block.AsAny().(anthropic.TextBlock); ok {
			fmt.Println(textBlock.Text)
		}
	}
}
```

**Check 1: the module and the import path.** The project starts with `go mod init claude-quickstart`, followed by `go get github.com/anthropics/anthropic-sdk-go/v2`. The `/v2` suffix belongs in both the `go get` command and the import line. Start the program with `go run .`.

**Check 2: the arguments.** `client.Messages.New` takes a context first, here `context.Background()`, and an `anthropic.MessageNewParams` value second. The prompt is wrapped twice: `anthropic.NewTextBlock` holds the string, and `anthropic.NewUserMessage` turns that block into an entry of the `[]anthropic.MessageParam` slice.

**Check 3: the error.** The call has two return values, a message and an error. Test `err` before touching `message`, as the `log.Fatal(err)` branch does.

**Check 4: reading the reply.** `message.Content` is a collection of content blocks. Range over it, call `block.AsAny()` on each one, and assert the result to `anthropic.TextBlock`. Read `textBlock.Text` only when `ok` is true.

The client itself comes from `anthropic.NewClient()` with no arguments. The SDK reads `ANTHROPIC_API_KEY` automatically, and it uses your `ant auth login` sign-in from the `ant` CLI unless that variable is set.